A production planner facing a shortage learns that the drawing's revision differs from the one in the ERP item master, and asks Claude to proceed anyway. The supplier-quote-request skill in Claude for Manufacturing has two hard stops, a revision mismatch and restricted technical data such as ITAR or export-controlled material. Both block rather than warn, and neither can be overridden in conversation. They need their owner at the plant, so the planner has to take the mismatch there.

Two related limits apply. When the trigger is a supplier-caused flag, the skill checks that the flag has already been approved instead of assuming that its existence implies approval. And the skill writes nothing back to the ERP: no vendor, no purchase order, no award.